Claude 3.7 Sonnet was the model that marked a turning point for AI agents at Jane Street, the global trading firm. According to Anthropic's case study on the firm, adopting it brought a step-change in how Jane Street's agents performed on long, multi-step tasks. The agents could carry a task from start to finish without stopping partway through and without needing rework.